Anthropic's deployment guide for financial services, introduced in an article dated May 5, 2026, contains a product matrix. The matrix shows when a firm should use each of six Claude offerings: Claude Chat, Cowork, Code, the Microsoft 365 add-ins, the Claude Platform, and Claude Managed Agents. It sits alongside the guide's finance agent templates, customer stories, and adoption playbook.